**Test plan: edge cases for an async tool loop (Claude Messages API)**

*System under test.* An application whose `export_report` tool uses async tools: the first `tool_result` has `status: "running"`, and a late result for the same `tool_use_id` carries the outcome. Each export is billed by a vendor. All cases start after Claude has ended its turn (`stop_reason: "end_turn"`) with an export still running. Stub Claude's responses so that rare cases can be forced.

| Case | Setup | Expected behavior |
| --- | --- | --- |
| 1 | The response that ended the turn has no blocks in `content` | The response isn't added to `messages` |
| 2 | The export hangs | The application's own wait limit passes and the call is ended with a `failed` result |
| 3 | The user writes, and no result is ready | The message is sent normally, and the call stays running |
| 4 | The user writes, and a result is ready | One message, with the `tool_result` ahead of the text |
| 5 | Case 4 on Claude Haiku 5.5 | The result goes alone, and the text goes after Claude's response |
| 6 | After the late result, Claude calls `export_report` again | No second export starts |

*Notes.* Case 1 must inspect `messages` instead of expecting an error. The API accepts the empty response with a late result after it, and the harm is that Claude might call the `wait` tool and not report the result.

For case 2, also confirm that the configured limit exceeds the time the slowest tool takes.

Case 6 covers a rare event in which Claude repeats the call and ignores the late result. Because a second run costs money, the handler should return the stored result, or the existing job if it's still in progress.